A long conversation cached while Claude Opus 5.5 handled it is not cached for Claude Opus 4.8. If Claude Opus 5.5 declines a turn and the request is retried on Claude Opus 4.8, the retry has to write the conversation to the cache of Claude Opus 4.8, unable to draw on the earlier one. (Fallback credit can bill the previously cached part at the read price.) The reason is a general Claude Platform rule: every prompt cache belongs to one model.